**I just became Facilitator of an MCP Interest Group, and I assumed I'd need to file a quarterly report like the Working Groups do. When's my first one due?**

You don't have one due. Under SEP-2149 (MCP Group Governance and Charter Template, Final, created 2025-01-15), Model Context Protocol Interest Groups have no formal reporting requirements. The quarterly updates at the end of January, April, July and October apply to Working Groups, the groups that produce concrete deliverables such as specification proposals, implementations and code.

Your Interest Group, which exists for discussion and knowledge-sharing, has a lighter expectation. It should keep two things current: its charter, which is the document describing the group's mission, scope and leadership, and its member list.